**Q: What goes in the request that creates a scheduled deployment in Claude Managed Agents?**

A scheduled deployment starts sessions on a recurring cron schedule, and you create it with `POST /v1/deployments`. The request passes `name`, `agent` (an id or a pinned version), `environment_id`, `initial_events` and `schedule`. The schedule has this shape, here for 9:00 on weekdays:

```json
"schedule": {"type": "cron", "expression": "0 9 * * 1-5", "timezone": "America/New_York"}
```

The `initial_events` start each run's work, so they need at least one `user.message` or `user.define_outcome` event. They differ from a session's `initial_events` in one respect: a deployment's also accept `system.message`.